Five dollars is written as `"500"` when limiting the spend of a session in the Claude Managed Agents beta. Reading that number as dollars overstates the cap a hundredfold, because the unit is the cent, and $25 is likewise written `"2500"`. A five-dollar hard cap on list-priced spend looks like this:

```json
{ "type": "limit", "max_list_cost": { "amount": "500", "currency": "USD" } }
```

US dollars are the only supported currency. A session created without a cap cannot gain one afterward, although an existing cap can be changed or removed. This object is the value of `budget` in the CreateSession request.